# Troubleshooting: marking a Claude user profile as ZDR-eligible fails

**Context.** To offer zero data retention (ZDR) to one of your customers (an end customer), you mark their user profile with `POST /v1/user_profiles/{id}`, a beta operation. The mark goes under the key `efs_edc_20261119` in `policy_attestations`, and other keys there stay as they are. It has two forms:

- `{"type": "list", "eligibility_list_id": "elst_..."}`, naming the version of Anthropic's eligibility list that you matched against
- `{"type": "policy"}`, for an end customer who meets criteria that Anthropic approved in writing

**Status 400.** Four causes are possible:

- The beta header is missing. Send `platform-efs-attestation-2026-11-05` in `anthropic-beta`, with no beta whose name starts with `user-profiles-`. In the SDK and the CLI, call the beta method and pass the beta yourself.
- The `elst_` ID names no published version, or it names a retired one. For a retired version, match against the newest version and use its ID.
- Your organization has no access to the eligibility list.
- You sent the `policy` value, but your organization has to name a list version.

**Status 403.** Either the credential lacks the developer role or higher, or your organization can't mark end customers. For the second case, check that the Platform Zero Data Retention terms were accepted and that the credential belongs to the organization serving your end customers.

**Status 503.** Anthropic couldn't check your access. Send the request again.

**Verifying the result.** A successful update shows the mark in the response's `policy_attestations`. To read it later, retrieve the user profile with the same beta header.